During code review of a smart-home setup assistant, a teammate spots a "show details" panel that renders the contents of every block in Claude's reply. The C# app has compaction enabled, the Claude API's beta context-management edit behind the flag `compact-2026-01-12`.

One block type has to be excluded from that panel. In the Anthropic C# SDK, the `Content` of a `BetaCompactionBlock` can hold secrets, so it must not be shown on screen or written to logs. The panel can still report what happened, because `Content` is null when compaction failed and a null test reveals nothing about the text:

```csharp
foreach (BetaContentBlock block in resp.Content)
{
    if (block.TryPickCompaction(out BetaCompactionBlock? compaction))
    {
        Console.WriteLine($"compacted: {compaction.Content is not null}");
    }
}
```

Here `resp` is the `BetaMessage` returned by `client.Beta.Messages.Create(...)`, and the output is only a true or false value.